Tomás, a contract developer, is building a booking tool for a physiotherapy clinic. He knows which Zoom endpoints to call, but he still has questions about logging in and about receiving live events, and he wants to know where to look.

The `build-zoom-rest-api-app` skill concentrates on endpoint-level detail for the Zoom REST API. It belongs to the partner-built Zoom plugin for Claude in anthropics/knowledge-work-plugins, and it names four related skills, each matched to a use:

- `zoom-oauth`: implementing OAuth flows and token management.
- `zoom-webhooks`: deep webhook implementation and the event catalog.
- `zoom-websockets`: WebSocket event streaming.
- `zoom-general`: cross-product patterns and community repos.

For the login work, Tomás goes to `zoom-oauth`. For events, he picks `zoom-webhooks` or `zoom-websockets`, depending on the delivery method. Questions that span several Zoom products belong with `zoom-general`.